`./scripts/test` in the Anthropic C# SDK (anthropics/anthropic-sdk-csharp) starts a Node-based mock API server before running tests. The server comes from `./scripts/mock` and listens on port 4010, though `TEST_API_BASE_URL` can point the tests elsewhere. Only the generated `Services` tests and their `*MultiClientTest` wrappers talk to it; everything else, the generated `Models` tests included, runs without it. Live tests against real cloud providers run only when this is set:

```bash
ANTHROPIC_LIVE=1
```